**Why a sandboxed command's requested hosts were refused**

A sandboxed command sometimes needs to reach specific hosts. In Claude Code's auto mode with the sandbox enabled, Claude can state those hosts on the command itself, and the reviewing classifier model considers command and hosts at once. Approval is narrow, lasting for that one command alone, so later commands do not inherit the access. If Claude Code instead rejects the list, check two settings, since having either one switched on causes the refusal: `strictAllowlist` and `allowManagedDomainsOnly`.